A platform engineer has Python 3.12 active and still cannot get `uv sync` to resolve tau2-bench, Sierra's benchmark for tool-using agents. Her first idea is to tell uv explicitly which interpreter to use.

That will not help, according to the τ-bench setup guide of Anthropic's "Picking the Right Model" workshop. The project declares `requires-python = ">=3.12,<3.14"`, and uv locks for that whole range. Some transitive dependencies, such as `aws-sdk-bedrock-runtime`, have no 3.13 wheel, so uv's 3.13 resolution split fails even on a 3.12 interpreter. Passing `--python 3.12` alone does not work, because the universal lock still resolves for 3.13.

The guide's fix is to narrow the line in the local clone's `pyproject.toml`:

```toml
requires-python = ">=3.12,<3.13"
```

She should then delete the stale `uv.lock`, re-run `uv sync`, and leave the edit uncommitted as a local workaround.